Gareth administers his company's laptops. A developer tells him that her agent still obeys company rules on a test machine, even though her code switches off every settings file it can. She asks which option she missed.

She missed none of the setting sources. In the Claude Agent SDK, `settingSources` (`setting_sources` in Python) covers user, project, and local settings. Endpoint-managed policy sits outside it and loads from the host whatever the option's value, including an empty array. Such policy can take the form of an MDM plist, a registry policy, or a managed settings file.

The way to disable it is on the machine itself. Gareth removes the managed settings file, plist, or registry policy from that host. Server-managed settings are a separate input, controlled by an Owner in the Claude organization, and this removal does not concern them.